After updating a company forecast for the latest quarter, a sell-side analyst named Derek wants to confirm that his sales, tax and share figures still agree with the schedules behind them.

Income statement checks in the audit-xls skill cover those three lines. The skill belongs to the earnings-reviewer plugin in Anthropic's GitHub repository anthropics/financial-services. Derek has to request model scope, the audit of the whole workbook, because these checks are among the integrity tests that run only there.

First, the revenue build should tie to the segment or product detail. Second, tax expense should equal pre-tax income × tax rate; the test allows for deferred tax adjustments, so a difference explained by deferred tax is permitted. Third, the share count should tie to the dilution schedule, which covers options, converts (convertible securities) and buybacks.